`/regulatory-legal:reg-feed-watcher` and `/regulatory-legal:policy-diff [reg]` are two skills of the regulatory-legal plugin in Anthropic's claude-for-legal repository. The first checks regulatory feeds now and reports what's new. The second diffs a specific regulatory change against the policy library. Policy diff compares against indexed policies, and if the policy library isn't connected, the diff runs against what the user pastes.